An agent that runs its early turns on Claude Fable 5.2 and hands later turns to an Opus model needs one that can read Fable's thinking blocks, the parts of earlier responses that hold the reasoning. Claude Opus 5.5 can't read them, and it can't read blocks from Claude Mythos 5.2 or Claude Sonnet 5.6 either. The reasoning is preserved when the conversation moves from any of those three models, or from Claude Opus 5.5, to Claude Opus 5.6.